**Can threshold compaction run asynchronously?**

*I set a token trigger and hoped summarizing would happen off to the side. Is there an async switch?*

No. Compaction at a token threshold runs inside the request that reaches the threshold, so it cannot run in the background. The Claude API's other kind, compaction on demand, can. You send the summary request, work continues while it runs, and you swap in the returned compaction block when it arrives. Background compaction can also be combined with keeping recent turns, where the summary covers only older turns and the last few stay word for word. Both kinds are in beta. If you send thinking blocks back on a model with preserved thinking, background compaction brings in the conditions that keep that thinking valid.